At month end, an accounting team lead wants to go through the consolidation rules his staff have submitted in TRES Finance and that still await a decision.

Mode B of the tres-rollup-review skill, in the TRES Finance plugin for Claude Code, is a standalone review of a submitted rollup rule or of existing pending rules. It fetches the pending rules with this query, reviews each one and produces a per-rule findings summary:

```graphql
query PendingRollupRules {
  subTransactionRollupRule(status: "Pending", limit: 50) {
    totalCount
    results { id name interval startDate endDate status rule createdBy createdAt }
  }
}
```

The status filter is title-case, with the values `"Pending"`, `"Active"` and `"Disabled"`. If `totalCount` comes back as 0, the skill tells Claude to say "No pending rollup requests in this org" and stop. The discovery skill, tres-rollup-rules, does not cover reviewing a rule someone submitted.